A small team builds a shift-scheduling tool for restaurants. A manager adds its connector in Claude, signs up, reaches the page asking whether Claude may access the account, and says no. The developer has written the allow button but hasn't decided where the decline button should lead.

That page is the permission screen, where a person allows an OAuth client such as Claude to access their account, and connector sign-up with Claude always shows it. Signing in with Claude is in beta. When the person declines there, the authorization server redirects to the `redirect_uri` from Claude's saved authorization request and includes two values: Claude's `state` and `error=access_denied`.

The `state` comes from Claude's request, not from the tool's own sign-in request to `auth.claude.com`. Any redirect after the screen's form uses status 302 or 303, because a 307 sends the form's contents to the client.